**Sharing an artifact with people who don't have a Claude account**

Recipients with no Claude account can still view and use something you built in a Claude chat, as long as they have the link. A sign-up request appears only for the parts of it that use Claude. This is how a published chat artifact works: a legacy artifact, made in a chat on a Free, Pro, Max, or Ultra plan, that you released by clicking "Publish."